**Q: Honestly, spreadsheets make my eyes glaze over. I run a small shop and I've never been a numbers person, so I assumed AI data help was only for analysts. Is there anything in it for me?**

Yes. Claude Academy's AI Fluency for Small Businesses course makes the point that AI can help even if you're not data-savvy, and it names three ways: brainstorming, spreadsheet formulas, and plain-language explanations of your numbers. You might ask for a formula to use in your inventory list, or for an everyday-language explanation of what a sales report shows.

The course's usual habits still apply. Remove identifying details before sharing data, and verify what comes back against what you know about your business.